**Runner output just stops, no error at all**

*Claude Code self-hosted runner is gone. Output ends abruptly. No fatal line, no error line. Now what?*

Look outside the runner. When a Claude Code self-hosted runner can't start on its own account, it prints a reason, either a line containing `[runner:fatal]` or one beginning with `error:`. A runner that the host kills prints neither.

If the output ends without either line, check whether the host or your orchestrator stopped the process, for example for exceeding a memory limit. Before concluding that there's no line, check the terminal or container logs as well, since an `error:` line is printed before the `--log-file` file is opened. Self-hosted environments are in public beta on Team and Enterprise plans.